**There's a `TLS certificate reloaded` line in the proxy log, but it's from 40 minutes ago and I ran setup just now. Does it count?**

It doesn't. On a Docker Compose install of a Claude Enterprise MCP tunnel, the line confirms the new server certificate only when its time is after setup ran. The command covers a full hour, so older lines can appear. From the deployment directory, keep rerunning it:

```bash
docker compose logs --since 1h mcp-proxy
```

Give it 2 minutes. If no `TLS certificate reloaded` line with a later time shows up by then, create the proxy and tunnel client containers again instead of waiting longer. This holds whether setup created the certificate authority or you supplied it. If you added hosts to the install, copy the new certificate to each one as well.